**`UserMessageParam::with()` has no role argument. Who sets the role?**

*Just learning the PHP SDK for Claude. I expected to pass `'user'` somewhere.*

The class does. In the PHP SDK for API version `2026-10-21`, each role has its own class (`UserMessageParam`, `AssistantMessageParam`, `SystemMessageParam`), and that class sets `role` itself:

```php
UserMessageParam::with('Hello, Claude');
```

The role classes are also where `fromArray()` and `withContent()` belong. Older examples may show `MessageParam::fromArray()` or `(new MessageParam())->withContent()`, and both now throw "Call to undefined method". Pick the class for the role you want and call the method on that class instead.